**Host firewall on the self-hosted Agent Proxy VM**

The self-hosted Agent Proxy for Claude Code runners, in public beta, may run on a VM that has no network firewall or security groups. In that case a host firewall such as nftables applies the proxy's inbound rules. Beyond those rules, it must also allow loopback, replies to outbound connections, and IPv6 neighbor discovery. Load it before the proxy starts, and verify that reloading the firewall service keeps the rules. Before closing the current SSH session, open a new SSH connection to test access.